Unit tests for a radio station's playlist auditor produce an odd pair of results. The filter that screens Claude's shell commands refuses `cat data.txt | grep x` but accepts `cat data.txt|grep x`.

That is the known limit of Anthropic's example Python validator for the Claude API's bash tool (`bash_20250124`). Its operator check compares whole tokens:

```python
SHELL_OPERATORS = {"&&", "||", "|", ";", "&", ">", "<", ">>"}

tokens = shlex.split(command)
for token in tokens[1:]:
    if token in SHELL_OPERATORS or token.startswith(("$", "`")):
        return False, f"Shell operator '{token}' is not allowed"
```

Any of those eight operators is caught when it stands alone as a word, and so is a token after the first that starts with `$` or a backtick. Without the spaces, `shlex.split` leaves `data.txt|grep` as one token, which matches nothing in the set. The check is a tripwire for obvious mistakes, so the auditor's real protection is to run the whole shell session inside a container or virtual machine.